A parking-garage operator's support bot runs on Claude Platform on AWS. Its developer has reserved a slot in the secrets store for a token that will let a script list staff views and other organization activity, and she can't work out what to put in it.

The slot can be deleted. The list is the Compliance API Activity Feed, which carries the `anthropic_access` events that Access Transparency creates when someone at Anthropic views your data. On Claude Platform on AWS, no Compliance API key is used to read it. The script signs each request with AWS credentials.

Permission comes from IAM. The principal whose credentials sign the request needs this action:

```
aws-external-anthropic:ListComplianceActivities
```

The Compliance API must also be on for the events to be readable.